# Runbook: shrink dynamic workflows on self-hosted Claude Managed Agents without turning them off

Use this runbook when workflow runs on a self-hosted Claude Managed Agents server start more agents than you want. An agent starts a workflow run, and the run in turn starts other agents.

**Look at the off switch last.** `workflows.enabled` (`CMA_WORKFLOWS__ENABLED`) is `true` by default. Setting it to `false` stops agents from starting runs, but it also leaves every agent that has workflows unable to start sessions.

**Pick the limit that matches the problem.**

- *One run is too wide.* Lower `workflows.max_live_threads_per_run` (`CMA_WORKFLOWS__MAX_LIVE_THREADS_PER_RUN`) from `64`. Agents beyond that number wait.
- *A session's runs are too wide together.* Lower `workflows.max_live_threads` (`CMA_WORKFLOWS__MAX_LIVE_THREADS`) from `128`. Changing `limits.max_live_subagent_threads` won't help, because these agents don't count toward it.
- *One run starts too many agents in total.* Lower `workflows.max_agents_per_run` (`CMA_WORKFLOWS__MAX_AGENTS_PER_RUN`) from `1000`. Take care here, since a run that requests more than the limit ends in an error.
- *A session opens too many runs.* Lower `workflows.max_open_runs` (`CMA_WORKFLOWS__MAX_OPEN_RUNS`) from `10`. At the limit, the server refuses to start another run.

**Stay within the ranges.** All four limits have a minimum of `1`.

| Setting | Maximum with `store.backend: postgres` | Maximum with `memory` |
| --- | --- | --- |
| `workflows.max_live_threads_per_run` | `2000` | `128` |
| `workflows.max_live_threads` | `2000` | `128` |
| `workflows.max_agents_per_run` | `10000` | `2000` |
| `workflows.max_open_runs` | `10` | `10` |

**Apply the change.** Under Docker Compose, edit `compose.config.yaml` and run these commands from its directory:

```bash
docker compose restart cma-server
docker compose ps cma-server
```

Confirm that the second command shows `healthy`, because the restart succeeds even if the server can't start.